**User, system, user: why the 400?**

*Our chat app lets people fire off two messages before Claude answers. If my system instruction lands between them, the Messages API call fails. It does follow a user turn, so what's wrong?*

The problem is what comes after it. A mid-conversation `system` message that carries content (`text`, `tool_addition` or `tool_removal` blocks) has to be followed by an `assistant` turn, or be the final entry in `messages`. A `user` message directly after it returns a 400 error.

```text
user, system, user        -> 400
user, system, assistant   -> accepted
user, system (last entry) -> accepted
```

Move the instruction so it comes after the user's latest input. If your app uses tools, watch a second rule with the same 400 error: the message may never sit between a `tool_use` block and its matching `tool_result`.